**New here, and I keep seeing "Claude Desktop on 3P" in Anthropic's changelog. What does the 3P part mean?**

It is short for third-party. Claude Desktop on third-party (3P) is the setup in which Claude runs through a provider that the organization chooses, with Amazon Bedrock as one example. The label matters when reading release notes, because some admin controls are described for organizations on this setup. Anthropic's December 12, 2026 changelog, for instance, lists the option to turn off live artifacts (interactive pages Claude saves on people's computers) under Claude Desktop on 3P.